**Matching history entries to the right limit**

Mei, a platform engineer, keeps a table of her organization's spending caps, filled from the Admin API. She wants to attach a change history to each row and has been matching entries by amount, which breaks when two amounts coincide.

The Compliance API activity feed from Anthropic (`GET /v1/compliance/activities`) offers identifiers for this. Spend limit activities include `tagged_spend_limit_id`, the tagged ID of the limit in the form the Admin API returns it, for example `"spl_01..."`. That is the value to join on, and it is listed for `platform_spend_limit_created`, `platform_spend_limit_updated` and `platform_spend_limit_deleted`.

The updated and deleted activities have a second identifier, `spend_limit_id`, which holds the limit's UUID. It is a different format, so Mei does not compare it with her `spl_01...` values. Both fields are optional and can be null, and her join handles entries without them.